# Keys and credentials across a database restore

Three kinds of secret need attention when an administrator restores the database of a self-hosted Claude Managed Agents server, and each has its own moment in the procedure.

The first is a vault credential, which an agent uses at an outside service. Turns that were unfinished can restart the moment the servers start, and their model and MCP calls restart with them. Agents are paused again only after the servers are up. When even a few minutes of use is unacceptable, revoke the credential before the restore, at the service that issued it.

The second is the encryption key. To keep agents paused, the administrator follows the backup restore procedure up to, but not including, its "Start the old server" step, and then starts only the servers. If the key was rotated since the backup, the server must be given both keys before that start.

The third is the server API key on Docker Compose. An operator who replaced it sets `CMA_SERVER__API_KEY` to the new key in the `.env` file of the release being started. Skipping this makes the old key work again.

The terminal matters too. Compose passes `ANTHROPIC_API_KEY`, `ANTHROPIC_AUTH_TOKEN` and `ANTHROPIC_BASE_URL` to `cma-server`, so none of them may be set where the service is started. If `COMPOSE_FILE` was exported for the stack, it is exported in that terminal as well. The operator starts `cma-server` alone, plus the load balancer `lb` when the stack uses `docker-compose.scale.yml`.

With the servers running, the administrator pauses agents again, repeats forced stops and redoes later changes such as revoking keys.